With an hour left before a newsletter goes out, a nonprofit's designer, Lucía, has chosen her image in a Claude chat. She would rather not open another website, find the picture again, and work through a separate checkout.

The Getty Images MCP server, listed in the Claude marketplace, licenses and downloads in one step. According to the listing, the user authenticates with a Getty Images account and then downloads a fully licensed file straight into their workflow, with no separate trip to gettyimages.com. Lucía signs in with her organization's Getty Images account, asks for the image she picked, and receives the licensed file for her layout. One condition applies: an existing Premium Access subscription or Editorial Subscription permission is required.